`BetaClaudeTagBundle` is the object returned by the beta Claude Tag Create Bundle endpoint, `POST /v1/organizations/claude_tag/bundles`. It represents a Bundle, a named set of access that Claude can use in Slack, and has seven fields:

- `type`: the value `"bundle"`.
- `id`: the identifier, which starts with `capp_`.
- `created_at`: the date-time of creation.
- `updated_at`: the date-time of the last change.
- `display_name`: the name, always set.
- `description`: what the Bundle is for, or null when it has none.
- `instructions`: instructions for Claude, or null when it has none.